A 50/40/10 split among valuation methods can be defended one reason at a time. High confidence in the projections supports 50% for discounted cash flow, a robust set of peers supports 40% for trading comps, and the low likelihood of near-term M&A holds precedent transactions to 10%. The split is illustrative and rests on invented numbers; it is the example rationale in Step 5 of Task 3 (Valuation Analysis) of the initiating-coverage skill in Anthropic's anthropics/financial-services repository.